**Which skill and command names does Claude Code reject?**

A name longer than 256 characters breaks Claude Code's naming rule for skills and custom commands. So does a name containing `<` or `>`, a hidden character, a direction-changing character, or a blank-like character. An item with such a name ends up in one of two states: it is left unloaded, or it is loaded with its `name` field ignored. Claude Code announces this at startup with the notice "skill or command name refused", prefixed by the number of names it turned down.